"Main is main, so why check how the job started?" asks a developer of a public transit-map library. Its GitHub Actions release job reaches Claude without a stored key, and he wants to drop one condition to make the setup shorter.

The condition lives in a workload identity federation rule, which maps GitHub's tokens to a Claude Platform service account and is created through the Admin API with an `org:admin` OAuth token. In Python, the rule's `match` argument reads:

```python
match={"audience": "https://api.anthropic.com",
       "claims": {"repository_id": "<repo-id>", "repository_owner_id": "<owner-id>",
                  "ref": "refs/heads/main", "event_name": "push"}}
```

The `"event_name": "push"` claim should stay next to `"ref": "refs/heads/main"`, because outsiders can start some other events on main and the branch claim alone would match those jobs. Even with both claims, every job started by a push to main matches the rule. The main branch must therefore be protected as well.